To make her chat application feel faster, Amara plans to download every instruction file and attachment the moment it connects to a Model Context Protocol (MCP) server. She also assumes the files must be on hand before a user can approve a workflow.

The MCP Skills extension (`io.modelcontextprotocol/skills`) forbids that design. Skills are directories with a `SKILL.md` file and optional supporting files, and a host application must not retrieve those files ahead of need. Connecting, listing and approving are all named as moments when fetching is not allowed.

Approval works without the files because it binds to the manifest, the list in the skill's entry giving each file's URI, SHA-256 digest and byte size. Amara's app can request approval using the entry from `skills/list` or `skills/get`, then call `resources/read` for `SKILL.md` when loading the skill and for supporting files when they are requested.